The four latency measures for a Claude API application are time to first token, time to first visible output, time to finish, and output speed. Each names a place where a wait comes from: the start of the response, the arrival of the first usable text or tool call, the completion of the response, and the rate at which tokens arrive between first and last. All four serve one judgment, which is made per completed task and on the wait the application's users actually feel.